# Custom tools in the Claude Agent SDK

An application built on the Claude Agent SDK often needs Claude to reach things that only the application knows about, such as an inventory database, an external API or a pricing rule. Custom tools meet that need. A custom tool is a function that you write and that Claude can call in the middle of a conversation. The SDK exposes such functions through its in-process MCP server, so any capability your application needs can be offered to Claude this way.

## The four parts

Python code defines a tool with the `@tool` decorator, and TypeScript code uses the `tool()` helper. In both languages you supply the same four arguments:

1. **Name.** The unique identifier by which Claude calls the tool.
2. **Description.** A statement of what the tool does. Claude decides when to call the tool by reading this text.
3. **Input schema.** The declaration of the arguments that the tool accepts.
4. **Handler.** The async function that executes when Claude makes the call.

The handler is given arguments that have already been validated. What it returns must be an object, and that object must contain `content`, an array of result blocks. Two more fields, `structuredContent` and `isError`, are optional.

## From definition to registration

A defined tool still has to be registered with Claude. You wrap one or more tools in a server by calling `create_sdk_mcp_server` in Python or `createSdkMcpServer` in TypeScript, and you pass that server to `mcpServers` in `query()`. The server is not a separate process. It runs in-process, inside the application that created it.